A solar installer's app reads customers' energy-usage graphs, and its product manager notices that Anthropic's Chartography scores differ from numbers seen elsewhere for the same benchmark. The mismatch is expected, because the setups differ.

Chartography is Surge AI's chart-reading benchmark. For its cost measurements, Anthropic ran the complete released 100-question set on Claude Managed Agents in the standard cloud sandbox, with tools, and used Claude Sonnet 4.6 as grader instead of the reference judge. Those scores compare only across Anthropic's configurations in that measurement. They do not compare to the published leaderboard, or to the Claude Opus 5.5 system card, whose results use a different grader and run at `max` effort. Run-to-run spreads reached up to 10 points, with two or three runs pooled per configuration. The manager can use the scores to rank those configurations against each other, treating small gaps as possible noise.